**Q: I'm trying to attach a resource to a Managed Agents session from Rust, but I can't find a `create` method on the resources accessor. Am I looking in the wrong place?**

You have the right accessor, but the method has a different name. In the Anthropic Rust SDK (anthropic-sdk-rust), the beta accessor `client.beta().sessions().resources()` has five methods: `retrieve`, `update`, `list`, `delete` and `add`. There is no `create`. A resource is attached to a session with `add`, which takes a `ResourceAddParams` value:

```rust
// params is a ResourceAddParams
client.beta().sessions().resources().add(params).await
```

The call sends `POST /v1/sessions/{session_id}/resources`. Awaiting it returns a `BetaManagedAgentsFileResource`.